**Do the Anthropic SDK's "client-side MCP helpers" replace the MCP SDK? I'd love to drop a dependency.**

No, keep both. The helpers are conversion functions: they translate between Model Context Protocol (MCP) types and Claude API types. They are meant for applications that manage their own MCP client connection, for example to a local stdio server, or to work with MCP prompts or MCP resources.

The MCP SDK for your language, such as the TypeScript MCP SDK, still supplies the client. The Anthropic SDK still calls Claude. What the helpers remove is the glue code between the two, the functions you would otherwise write by hand to reshape an MCP tool, prompt message or resource into the form that the Claude API accepts.